**Five read routes behind `memoryStores.get`**

One IAM permission, `memoryStores.get`, opens five routes on Claude Models on Google Cloud (Anthropic managed):

```
GET /v1/memory_stores/{memory_store_id}
GET /v1/memory_stores/{memory_store_id}/memories
GET /v1/memory_stores/{memory_store_id}/memories/{memory_id}
GET /v1/memory_stores/{memory_store_id}/memory_versions
GET /v1/memory_stores/{memory_store_id}/memory_versions/{memory_version_id}
```

Together they return the store, the memories inside it, and its version history. All three predefined roles (Admin, User and Viewer) carry the permission, so granting `roles/claude.viewer` gives read access to memories and to their versions as well.